**Who spoke for the IRC in Anthropic's interview about the Burkina Faso project? I assumed it would be someone newly brought in to handle AI.**

She was not a recent hire. Anthropic spoke with Kristy Crabtree, the global lead of technology for programs at the International Rescue Committee (IRC), who had spent 15 years at the organization by the time of the interview. Her work there sits where humanitarian programs and technology meet. The conversation covered a pilot in Burkina Faso that uses Claude to take inconsistent frontline health data and turn it into dashboards that work offline.